Environment variables that a plugin's MCP servers require should be documented in its README, and the MCP configuration itself sits at the plugin root in `.mcp.json`. Complex hook logic is better handled by a prompt-based hook, configured like other hooks in `hooks/hooks.json`. To show when an agent should trigger, its description carries `<example>` blocks, and its markdown body holds the system prompt. Claude follows these rules in Phase 4 of create-cowork-plugin, a skill in Anthropic's knowledge-work-plugins repository.